**The second model name to update when a request has an advisor**

Changing only the request's main model ID to Claude Fable 5.2 or Claude Mythos 5.2 can produce a 400 `invalid_request_error` if `tools` still points at an older model for advice. That main model, called the executor, refuses Claude Fable 5.1, Claude Mythos 5.1 and every other advisor apart from two:

```text
claude-fable-5-2
claude-mythos-5-2
```

Put one of those IDs in the `model` field of the advisor tool, a beta feature of the Claude API. Because this edits `tools`, make the change in new conversations.